**scVI/scANVI troubleshooting: memory errors**

The scvi-tools skill in Anthropic's bio-research plugin (knowledge-work-plugins repository) includes memory errors in its troubleshooting table for scVI and scANVI, the models it uses for batch correction and integration of single-cell RNA-seq data. The table attributes a memory error to having too many cells. It suggests two measures: reducing `batch_size`, an argument of the model's `train` method, and using a GPU.